# Decision guide: does this event belong in chronology.md?

The /chronology skill in Anthropic's litigation-legal plugin (GitHub repository anthropics/claude-for-legal) writes a matter's timeline of facts to `chronology.md`. In its in-house `--matter` mode, counsel's own log lives in a different file, `history.md`. These questions follow the skill's instructions to Claude for placing an event.

**1. Is the event recorded anywhere?**
Look in the documents, then among the facts captured in the matter file `matter.md` and in the configuration. If it is in none of them, it stays out, because the skill forbids inventing events. The "Gaps" section of the chronology may still list it as missing.

**2. Is it counsel's internal action or a fact of the dispute?**
Internal actions go to `history.md`. Issuing a hold is the skill's first example: it is logged in `history.md` and usually kept out of the chronology, since it is not a fact of the dispute. Drafting a reserve recommendation memo is the stricter example and goes in `history.md` only.

**3. Does it show something about the dispute itself?**
Such an event goes in the chronology with a significance tag. The skill's illustration is a breach notice sent by the counterparty on March 14. It is tagged 🟡 (Relevant) because it establishes the counterparty's knowledge. When the intake referenced the notice, it appears in `history.md` as well.

**4. Do two documents give different dates for it?**
Both entries go in, with a flag. The skill does not have Claude pick a winner. Counsel resolves the conflict, which may require interviewing a witness or pursuing further discovery.